Access to resources like repositories reaches Claude through Claude Tag Bundles. When a person tries to attach or detach one in Slack or claude.ai and the attempt is refused, the cause can be Claude Tag read-only mode, which blocks both actions when done by hand. The mode helps keep in place what a pipeline set with the Claude Tag API (beta, Claude Enterprise organizations only).